**Aren't "Amazon Bedrock" and "Claude Platform on AWS" two names for one thing? I've been treating their agent memory rules as interchangeable.**

They are separate platforms, and their rules for Claude Managed Agents memory stores (persistent memory across sessions, in beta on both) differ.

On Amazon Bedrock, memory store requests use the `managed-agents-2026-04-01` beta header, not `agent-memory-2026-07-22`. The agent accesses a store through memory tools that the service runs instead of a directory mounted in the sandbox, and setup follows AWS's documentation.

On Claude Platform on AWS, memory store calls use `agent-memory-2026-07-22`, and adding `managed-agents-2026-04-01` to the same call returns a 400 error. Sessions on self-hosted environments can't attach memory stores there. Confirm which of the two your code targets before choosing a header.